**Comparing price and speed across current Claude models**

*How do Fable, Opus, Sonnet and Haiku stack up on cost and latency right now?*

These are base prices per million tokens (MTok), with comparative latency relative to the current lineup:

| Model | Input / output per MTok | Latency |
| :-- | :-- | :-- |
| Claude Fable 5.2 | $8 / $40 | Moderate |
| Claude Opus 5.6 | $4 / $20 | Moderate |
| Claude Sonnet 5.6 | $2 / $10 | Fast |
| Claude Haiku 5.5 | From $0.10 / $0.50 | Fastest |

Claude Sonnet 5.6 costs half as much as Claude Opus 5.6, which costs half as much as Claude Fable 5.2. The Claude Haiku 5.5 figures are starting prices. The latency labels only rank the models against each other. Actual latency depends on prompt length, output length, and thinking effort.